**Q: A nightly job of ours has to grant and revoke admin roles in our Claude Console organization with nobody signed in. Is there a supported way to do that with a key?**

Yes, through an exception that an admin of the organization can make. API keys normally can't perform Admin API sensitive actions, the requests that change access, weaken protections, or move data. The exception exists for two cases: an automated job that has to manage admins, like yours, and a tool that can't send an access token. If the job uses a personal key or service account key, the linked account must also be an admin.

Weigh the cost first. Once the exception is on, anyone who finds a leaked key can perform sensitive actions too.